**`BetaMessageNewParams` and its companion types (Go, MCP connector)**

`anthropic.BetaMessageNewParams` is the request struct for the MCP connector, the Claude API beta that lets Claude use a remote MCP server's tools. Its fields take beta types as well. `Tools` is a `[]anthropic.BetaToolUnionParam`, and `Messages` is a `[]anthropic.BetaMessageParam`. A user turn is built with `anthropic.NewBetaUserMessage` wrapped around `anthropic.NewBetaTextBlock`, and the finished struct goes to `client.Beta.Messages.New`.

```go
Messages: []anthropic.BetaMessageParam{
    anthropic.NewBetaUserMessage(anthropic.NewBetaTextBlock("List my open tickets")),
},
```